**Using `managed-mcp.json` and `managedMcpServers` together in Claude Code**

`managed-mcp.json` deploys a fixed set of MCP servers with exclusive control, and `managedMcpServers` (Claude Code v2.1.259 or later) is the managed setting that provides remote servers. An administrator can deploy both. Claude Code then loads the servers from the file and the provided servers together. If a name is defined in both places, the entry in `managed-mcp.json` is the one that takes precedence.